**Q: I'm new to this and confused. scvi-tools wants raw counts, but I've seen gene selection done on normalized data. How do I do both without losing the counts?**

Save a copy of the counts before you normalize anything. The scvi-tools skill in Anthropic's Bio-Research plugin marks this step as critical in its data preparation reference: "Always preserve raw counts before any normalization." One line stores them in a layer called `counts`:

```python
adata.layers["counts"] = adata.X.copy()
```

After that, you can normalize the data for other purposes, such as selecting highly variable genes (HVGs), while scvi uses the counts layer. You point the model at that layer with `layer="counts"` when calling `setup_anndata()`, which registers the data.